**I signed out of Claude for M365, but a Claude account ID is still sitting in the add-in's settings in local storage. Does that mean the add-in is still using it?**

Current versions don't use it. Versions of the add-in from early December 2026 saved two extra values in the settings in local storage: the ID of the Claude account and a one-way hash of the Entra ID object ID last seen on the device. Current versions of Claude for M365 neither use nor update either value. Both stay with the settings, including after sign-out, which explains why you can still find the ID there.